**`MessageParam` as a union in Anthropic SDKs**

`MessageParam` is the Anthropic SDK type for a message sent to the Claude Messages API. In the SDK versions that use API version `2026-10-21`, such as Python v2 and TypeScript v1, it is a union of `UserMessageParam`, `AssistantMessageParam` and `SystemMessageParam`, one per role. The beta type `BetaMessageParam` is split likewise into `BetaUserMessageParam`, `BetaAssistantMessageParam` and `BetaSystemMessageParam`. The split does not alter what is sent: requests have the same fields and values as before.